**What the meeting with legal is about**

Darius manages a product and has been told that legal will be assessing his new feature. He expects an opaque form and wonders what he should be ready to explain.

The `pia-generation` skill in the privacy-legal plugin of Anthropic's anthropics/claude-for-legal repository gives a short description of a Privacy Impact Assessment (PIA): "A PIA is a conversation with the product team, captured." According to the skill, that conversation asks five things:

- what data
- why
- how long
- who sees it
- what could go wrong

The skill's role is to structure this conversation and then write the output in the team's own format, learned from a seed PIA during the plugin's cold-start. Darius can prepare by having answers to those five questions about his feature.